**Worked example: a quarterly estimate with tax-season-organizer**

This example applies the short version of the US federal estimated-tax math in the tax-season-organizer skill, part of Anthropic's Small Business plugin. The business figures are invented for illustration, and the result is prep material for an accountant, not tax advice.

Suppose a non-seasonal US business shows year-to-date (YTD) net profit of USD 60,000 after six months. It has paid USD 20,000 in estimated tax, and two quarters are still ahead.

**Annualize first.** The skill's math runs on projected full-year profit, not on the YTD figure, and both numbers are shown with labels:

```
annualized net = YTD net ÷ months elapsed × 12
```

Here, 60,000 ÷ 6 × 12 = USD 120,000. Had the business been seasonal, the skill would have Claude ask the owner instead of straight-lining.

1. **Self-employment (SE) tax** is annualized net × 0.9235 × 0.153, which gives USD 16,955.46.
2. **Adjusted net** is annualized net minus half of the SE tax, since that deductible half offsets income: 120,000 − 8,477.73 = USD 111,522.27.
3. **Federal income tax** uses the bracket rate suited to the business type and estimated annual income. This owner gave no bracket, so the 22% default applies and must be noted explicitly as an assumption. Applied to adjusted net, it comes to USD 24,534.90.
4. **Total annual liability** is income tax plus SE tax, or USD 41,490.36.
5. **The quarterly payment** is liability minus payments made, divided by the quarters still ahead: (41,490.36 − 20,000) ÷ 2 = USD 10,745.18.
6. **The safe harbor check** notes whether the owner should verify against prior-year tax. The benchmark is 100% of that tax, or 110% if adjusted gross income (AGI) is over USD 150k.